# Integration test plan for a Claude Managed Agents research agent

The agent under test uses the Notion MCP (Model Context Protocol) server and the built-in tools in `agent_toolset_20260401`. Its credentials come from a vault, Anthropic's managed credential store, attached through `vault_ids` at session creation.

**Test A: wrong kind of Notion token.** Store an `ntn_` integration token as the credential for the Notion MCP server. Such a token authenticates against Notion's REST API, a separate auth system, so the MCP server will not accept it.
- Expect session creation to succeed, since an invalid credential does not block it.
- Expect a `session.error` event that describes the MCP auth failure.

**Test B: retry timing.** Continue the session from Test A. The next authentication attempt comes at the following transition from `session.status_idle` to `session.status_running`, so drive the session through that transition before judging the outcome.

**Test C: oversized MCP result.** Have an MCP tool return 140,000 characters. Anything above 100,000 characters is written automatically to a file in the sandbox.
- Expect the agent to receive a truncated preview and the file's path, not the whole output.
- Expect the complete content to be available by calling `read` on that path.

**Test D: oversized built-in result.** Run a `grep` that produces the same volume. The expectations match Test C, because offloading covers built-in agent tools as well as MCP tools.

**Fixture notes.** Size the payloads for C and D in characters. The limit corresponds to roughly 25,000 tokens, but the trigger is the character count. No setting turns offloading on, so neither test needs extra configuration.